A two-person shop sells a code-review bot running on Claude Opus 5.5. They have postponed upgrading because they expect a newer model to raise their bill or change the size limits their diff handling is built around.

Comparing the listed specs of Claude Opus 5.6, the current Opus model, removes those two worries. It matches Opus 5.5 on the 1M-token context window and on the 128K-token max output for the synchronous Messages API. The base price is the same $4 input and $20 output per million tokens. Both models have adaptive thinking always on, where the model decides how much to think, and both default to `medium` effort on the Claude API.

The reliable knowledge cutoff differs: October 2026 for Opus 5.6 against June 2026 for Opus 5.5. Anthropic's migration guide covers what changes in the move.